**Shared bucket across workspaces. Does the "watch for new objects" check still work for EFS?**

No. For Enterprise Frontier Safeguards (EFS, in beta) on Claude Models on Google Cloud (Anthropic managed), the normal check is to send test requests to the new workspace and watch for new objects under `safeguards-data/slab/` in your organization's folder. Once another workspace is already sending data to that bucket, new objects stop being evidence that the new workspace's bucket selection took effect.

Get in touch with your Anthropic account team and ask them before any real traffic goes to the workspace. Until the selection takes effect, Sealed Safety Data might go to Anthropic-managed storage, so keep your traffic on existing workspaces and send the new one only test requests with no sensitive data.